# Questions developers ask about effort and thinking in the Claude API

A Claude API request controls thinking with the `thinking` field and sets its effort level in `output_config.effort`. Thinking is turned off with `{"type": "disabled"}` on Claude Opus 5 and Claude Haiku 5.5, and with `{"type": "between_tools"}` on Claude Sonnet 5.5.

**Can I run `max` effort and skip thinking?**
Not on Claude Opus 5, Claude Sonnet 5.5, or Claude Haiku 5.5. With thinking off, these three models reject both `xhigh` and `max` with a 400 `invalid_request_error`. Bring effort down to `high` or below, or switch to adaptive thinking.

**My task needs `xhigh`. What do I send?**
Adaptive thinking is the route to `xhigh` and `max` on those three models, since `high` is their ceiling while thinking is off. Either omit `thinking` or state the type:

```json
{
  "model": "claude-opus-5",
  "thinking": {"type": "adaptive"},
  "output_config": {"effort": "xhigh"}
}
```

**An effort error says "thinking is disabled", but I never sent `"disabled"`. Why?**
The phrase includes `"between_tools"`. A Claude Sonnet 5.5 request with that type counts as having thinking disabled, both in the error about effort being too high and in the one saying that effort cannot change.

**What does "enable thinking" ask for in those errors?**
It asks for adaptive thinking: drop the `thinking` field or send `{"type": "adaptive"}`.

**Does lowering effort let me turn thinking off on Claude Mythos Preview?**
No. Claude Mythos Preview always thinks, and `"thinking": {"type": "disabled"}` gets a 400 `invalid_request_error` from it. Leave `thinking` out of the request and lower effort.